User prompts and assistant responses appear in both kinds of Compliance API session transcript: local ones, from sessions on users' machines, and remote ones, from sessions in the cloud. These endpoints serve Claude Enterprise organizations only. OpenTelemetry logging for Cowork and Claude Code can deliver the same prompts and responses to your OTLP collector, with one condition attached: what it includes is subject to the content-capture settings an admin configures.